**Q: Is on-demand compaction out of beta on Google Cloud and Microsoft Foundry, and does it have its own API there?**

Its status is Beta on Claude Models on Google Cloud (Anthropic managed and Google managed) and on Microsoft Foundry (hosted on Anthropic and hosted on Azure). The API listed as supporting it on those offerings is the Messages API.

In practice, a compaction request is a Messages API request that sends the conversation as it stands, together with the `compact-2026-09-04` beta header and this parameter:

```json
"compaction": {"type": "summarize"}
```

Claude responds with one `compaction` block containing the summary and a signature. Support is limited to select models: 17 on both Google Cloud offerings and Anthropic-hosted Foundry, and 7 on Azure-hosted Foundry.